`limited` networking with an explicit list of hosts reduces the risks that `unrestricted` networking brings to a Claude Managed Agents (beta) cloud environment. This `networking` value suits an agent that installs packages:

```json
{
  "type": "limited",
  "allowed_hosts": ["api.example.com"],
  "allow_package_managers": true
}
```

The sandbox can reach `api.example.com` because it appears in `allowed_hosts`. It can also reach the package manager hosts, a set of public package registries and code hosts, because `allow_package_managers` is `true`.